# Troubleshooting: Checking a PDF Request to the Claude API (Python)

**Situation:** A Python program sends a PDF to Claude through the Claude API, and the request does not work as intended. Comparing the code with the correct form, one field at a time, isolates mistakes in how the file is prepared and labeled.

**Reference form**

```python
import base64

with open("earth.pdf", "rb") as f:
    file_bytes = base64.standard_b64encode(f.read()).decode("utf-8")

document_block = {
    "type": "document",
    "source": {
        "type": "base64",
        "media_type": "application/pdf",
        "data": file_bytes,
    },
}
```

**Check 1: Was the file opened in binary mode?** The second argument to `open` should be `"rb"`, so that `f.read()` returns the raw bytes of the PDF.

**Check 2: Is the data a base64 string?** Base64 represents binary data as text. The bytes pass through `base64.standard_b64encode`, and `.decode("utf-8")` then turns the result into a string. That string is the value of `"data"`.

**Check 3: Is the outer type `"document"`?** The dictionary is a content block, a typed piece of a message. Images use `"image"` in this position, while PDFs use `"document"`.

**Check 4: Is the media type right?** A PDF is labeled `"application/pdf"`. An image value such as `"image/png"`, left over from earlier code, belongs only with image files.

**Check 5: Are the fields nested correctly?** Two keys are named `"type"`. The outer one identifies the block as a document, and the inner one, inside `"source"`, is `"base64"`. Both `"media_type"` and `"data"` sit inside `"source"` as well.